A product manager at a recruiting firm hears that her company's agents already save what they learn while working. She asks a developer why they would need a second feature that also deals with what agents remember.

In Claude Managed Agents, the two features do different jobs at different times. Memory lets each agent capture what it learns as it works, so it operates during the task and for the individual agent. Dreaming refines that memory between sessions: it pulls shared learnings across agents and keeps the memory up to date. Anthropic presents the pair as a memory system for self-improving agents, with memory recording and dreaming refining. At the May 19, 2026 announcement, memory was in public beta as part of Managed Agents, while dreaming was in research preview and required developers to request access.